An indie tabletop-game studio wants a full campaign sourcebook, about 200K tokens of towns, characters, and encounters, from a single request. Its developer currently generates chapters one at a time with Claude Sonnet 5.5 and glues them together with a script.

On the synchronous Messages API the stitching cannot be avoided, because Claude Sonnet 5.5 outputs at most 128K tokens there. The Message Batches API has a higher ceiling in beta: up to 300K output tokens when the request carries this beta header:

```
output-300k-2026-03-24
```

A 200K-token sourcebook is above the first limit and within the second. Both conditions are needed for the larger figure, namely the Message Batches API and the header. Batch API requests are also priced 50% below the base input and output rates.